Claude Tag, which is Claude working in a Slack workspace, cannot read a Slack canvas. This sets canvases apart from several other things in Slack that it can use, such as the messages in the thread where it was mentioned and files attached to a message within their size limits. Material that exists only in a canvas isn't available to Claude for a task.